Normally, after a stop in Claude Managed Agents (beta) with async tools, an idle event carries the stop's own reason only if no script is open. A failed restart is an exception. Say you answer the last call that waits on you, or the server picks its work back up on a `running` thread, and an `exhausted` error from outside a model request occurs at that moment. An `exhausted` error is a `session.error` event with that `retry_status` type. The thread idles with its scripts still open, and the event's reason is `retries_exhausted`.